**A research agent whose payload swells each round**

Each search that a research agent runs adds a tool call and its result to the history, and a stateless client ships that whole history back to Claude every round. Uploading, validating and tokenizing the same earlier messages happens again each time. If the server keeps the history briefly, the agent transmits just the latest messages, so its requests remain small and the wait for the first token is lower and more even as rounds pile up. The Messages API offers this through the `thread` field of message threads, a beta feature that also suits long chats.